**What filter should I apply to the public keys that the Compliance API serves for our Access Transparency log? Python, if it matters.**

Two conditions, both necessary, for the transparency log (beta): you support the key's algorithm, and its fingerprint is listed in Anthropic's Published key fingerprints table. Work out the fingerprint locally as the SHA-256 of the base64-decoded `public_key`:

```python
import base64, hashlib

fingerprint = hashlib.sha256(base64.b64decode(public_key)).digest()
```

Drop any key in the verifier key set that misses either condition. Take each key's dates from the published table as well. The table also decides which keys must sign, whatever the key set contains. If one of those required keys is absent from the key set, reject the newly fetched checkpoint.